`permissions.disableBypassPermissionsMode`, `disableAutoMode` and `autoMode` are managed settings that govern permission modes for Claude Code in Claude Desktop. Setting the first to `"disable"` prevents users from enabling Bypass permissions mode. Setting `disableAutoMode` to `"disable"` makes Auto mode unavailable in the mode selector; this key is also accepted under `permissions`. `autoMode` customizes what the auto mode classifier trusts and blocks across the organization.

```json
{
  "permissions": { "disableBypassPermissionsMode": "disable" },
  "disableAutoMode": "disable"
}
```